# Anatomy of a skill usage row

The Claude API endpoint Get Skill Usage (`GET /v1/organizations/analytics/skills`, for Claude Enterprise organizations) returns its results as rows in a `data` array. Apart from optional grouping fields, a row's contents fall into four families.

**Identity.** Four fields say which skill the row describes. `skill_name` is the skill's name. `skill_display_name` supplies a readable name when `skill_name` is an opaque skill id, and it can be null. `plugin_id` names the plugin that the skill came from, and it is null when that isn't known and for Anthropic's plugins. `share_status` is `organization`, `private` or `public` for claude.ai skills. It is null for skills used only in Claude Code or Office, and when share-status reporting is not yet available for the organization.

**Counts.** Three numbers sit directly on the row: `distinct_user_count`, `enable_count` and `invocation_count`.

**Price and spend.** The row also carries `attributed_list_price`, `estimated_overage_spend` and `currency`. Unlike the counts, these three are strings in the example response.

**Product surfaces.** A surface is a product in which the skill was used, and each has its own nested object: `chat_metrics`, `claude_code_metrics`, `cowork_metrics`, `office_metrics` and `chat_cowork_unified_metrics`. The last one covers Chat and Cowork unified, which puts Cowork's features inside claude.ai chat. It is left out of the response entirely where that feature is not available.

An excerpt with placeholder values shows the difference in types:

```json
{
  "skill_name": "skill_name",
  "share_status": "organization",
  "invocation_count": 0,
  "currency": "currency",
  "cowork_metrics": {
    "distinct_session_skill_used_count": 0
  }
}
```